A travel planner on a Pro plan researches hotels with Claude in her browser at the office. At the end of each day she pastes the conversation into an email to herself so she can pick it up on her home computer.

She can drop that habit. On her plan, the Claude in Chrome side panel runs as a Claude Cowork session, and conversations held there are saved to her history and can be reopened on her other devices. The panel also uses the same interface as Cowork on the web and desktop.

This behavior applies on Pro, Max, Ultra, and Team plans. On Enterprise plans it applies only where an admin has enabled Cowork in the cloud and Claude in Chrome; otherwise the side panel keeps the classic experience.